On a developer's workstation, the only place a region is written down is `~/.aws/config`. Her Rust command-line tool for summarizing astronomy observation logs finds it without help, yet she wonders whether a PHP web front end for the same project would.

The beta client for Claude Platform on AWS first uses a region set in code: `aws_region` in Python, `awsRegion` in TypeScript and PHP, `AWSRegion` in Go, `.region()` in Java and Rust, or `AwsClientOptions.AwsRegion` in C#. When that is absent, it reads `AWS_REGION`, and every SDK except Java then tries `AWS_DEFAULT_REGION`. The TypeScript and Rust SDKs go on to check the AWS config file, which explains her Rust tool. Java reads the environment only through `AwsBackend.fromEnv()`, whose provider chain checks that file too. For the PHP front end, she passes `awsRegion` or exports her workspace's region:

```bash
export AWS_REGION='us-west-2'
```